Whether an organization can manage webhook endpoints at all follows the first rule that fits it. With HIPAA readiness enabled, it can't use them. Otherwise, if it can use customer-managed encryption keys, it has them. Any other organization, including one with only customer-owned storage, asks its Anthropic account team for access. When the feature is off or HIPAA readiness is on, requests for Claude API organization webhooks (beta) under `/v1/organizations/webhooks` fail with a `404`.